**Compaction and context editing: release status**

Compaction and context editing are beta features on all five Claude platforms: the first-party Claude API, Claude Platform on AWS, Amazon Bedrock, Google Cloud Vertex AI and Microsoft Foundry. Neither is generally available on any of them. For Claude Fable 5.2 and Claude Mythos 5.2 on Bedrock, on-demand, background and keep-tail compaction are not listed as supported, so code should not rely on them.